**Old tunnel tokens work, but new ones are refused**

A Claude Enterprise MCP tunnel can keep running on its current tokens while an Owner is unable to create fresh ones. The expiry of a connect token is the deadline, so contact your Anthropic account team ahead of it and ask how to permit new API keys. Setup tokens and connect tokens both depend on that permission. The message in claude.ai for this state is "Creating tunnel tokens is turned off for this organization".